Daniel manages operations at a property firm. He has packaged the company's procedures for an agent, but the background material has no home: a long technical description, the layouts of several intake forms, and separate notes for money matters and for contracts. The Agent Skills format suggests an optional `references/` directory for this, next to the skill's required `SKILL.md`. It holds additional documentation that agents read when they need it. Daniel's detailed technical reference fits in `REFERENCE.md`, and his form templates or structured data formats fit in `FORMS.md`. Material for one domain gets a file of its own, such as `finance.md` or `legal.md`. With that layout, an agent filling in an intake form can open `FORMS.md` at the moment the task calls for it.